A bookkeeper at a small studio is sent a link to a block explorer page showing a transfer from the studio's wallet, and the transfer needs to go into the books. Retyping the on-chain details by hand is what he hopes to avoid.

In Claude Code, the TRES Finance plugin offers the `tres-explorer-tx-to-ledger` skill, which adds a blockchain explorer transaction to the TRES Finance ledger. It accepts either of two inputs: an explorer URL or a transaction hash. Given one of them, the skill parses the on-chain data into a structured ledger entry. The bookkeeper can provide the link he was sent, or supply just the hash if that is all he has.